**Found, judged too minor, left out**

A model can identify a bug during review and still omit it from the report if the prompt told it to mention only issues above a certain bar. Claude Sonnet 5 might do this when it runs inside a code-review setup that was tuned for an older model, and the initial result looks like missed bugs in an evaluation. The right label for such a drop in recall is most likely a harness effect: it comes from the surrounding prompts, and it is not a capability regression.